# Worked example: correcting a planning summary about MCP Tasks and Events

An engineer who builds on the Model Context Protocol (MCP) drafts a summary of the Tasks and Events Working Group's goals for her team. The group develops Tasks, MCP's foundation for durable asynchronous execution, and defines how servers notify clients of state changes. Her draft reads:

> The group succeeds once one Tier-1 SDK has a reference implementation. That work is in progress, has an owner, and has no date. Tasks will stay an extension, and testing is not among the goals.

A colleague checks each statement against the group's work items and success criteria.

"One Tier-1 SDK" is too few. The criterion calls for reference implementations in at least two Tier-1 SDKs.

The second sentence is wrong on all three points. No status is listed for the item "Reference implementation in Tier-1 SDKs", so it cannot be called in progress. Its champion is TBD, so it has no named owner. It does have a target date, given as "End April".

"Tasks will stay an extension" reverses the goal. Success means that `io.modelcontextprotocol/tasks` is fully stabilized using implementation feedback and then promoted from extension to core MCP protocol.

Testing is a stated goal as well, since conformance test coverage for the new primitives is a criterion of its own.

The corrected summary reads:

> Among its criteria, the group needs reference implementations in two or more Tier-1 SDKs and conformance tests covering its new primitives. The SDK item targets "End April", with no status and a champion still to be determined. Tasks is meant to be stabilized from implementation feedback and moved into the core protocol.